**I patched a user's extension attribute five minutes ago, and their Claude Office add-in still acts unconfigured. So the write must have failed?**

Not on that evidence. Microsoft Graph writes succeed immediately, but the add-in doesn't read these values from Graph. It reads them from the user's ID token at NAA sign-in, and Azure's STS, the service that issues the token, caches token claims. Expect up to an hour before the new value appears for a given user. An add-in that behaves as if unconfigured right after the PATCH is showing that cache, not a failure.

Ask the user to wait and retry. Fully quitting the Office app, not just closing the taskpane, forces a fresh NAA token on the next launch.